**A small `localhost` edit that put a live app in review**

A live Linked billing app can move to **In review** after nothing more than an edit to its `localhost` redirect URI. The Claude Console doesn't check that URI against proven domains, and it never had to match the homepage's domain, but editing it counts as a redirect URI change and goes to Anthropic for review, unless the organization has invoiced billing. URIs on `127.0.0.1` and `[::1]` behave identically. The Claude Platform OAuth beta calls all three local redirect URIs.